The Intermediate File Rule is part of the tear-sheet skill in the S&P Global partner-built plugin, published in the GitHub repository anthropics/financial-services. The skill builds company tear sheets as Word documents from S&P Capital IQ data retrieved through S&P Global MCP tools. Under the rule, all data those tools return must be persisted to structured intermediate files before the document is generated. The files, not the conversation context, are "the single source of truth for every number in the document."